**Q: The key policy matches the setup page, yet attaching fails on Claude Platform on AWS. Could it be the key itself, or my login?**

Either one can be the cause. For customer-managed encryption keys (CMEK) on Claude Platform on AWS, the key must meet all of these conditions:

- It is enabled.
- It is single-Region.
- It is in the same AWS account and region as the workspace.

Your own permissions count as well. The principal you're signed in as needs `kms:DescribeKey`, `kms:Encrypt`, and `kms:Decrypt` on the key, and attaching fails if any of them is missing. Claude Platform on AWS has no **Verify** step, so these problems show only when you attach the key.